Although Claude for Foundation Models works inside an Apple framework, it does not route traffic through Apple. This beta Swift package, which offers Claude as a server-side model in Apple's Foundation Models framework, sends each request from the app directly to the Claude API. Apple has no place in the request path, so neither the prompts nor the responses are visible to Apple.